The StockPilot workshop, part of Anthropic's Code with Claude 2026, reports measured results for decomposing its inventory agent with Skills and code execution on Claude Managed Agents. According to those results, the eval score across 12 tasks was 71% before the decomposition and 92% after it. The workshop notes that LLM variance is ±8 points per run, and it keeps the score ranges in `evals/reference_scores.json`.